Reading a draft email to a new prospect, a landscaper notices a sign-off he would never use, and he wonders whether he will have to fix it on every batch. Anthropic's small-business plugin addresses this in its outreach-composer skill, which writes prospect emails in the owner's voice. After presenting a sequence, Claude is told to ask what to change and to expect edits, since "the first pass is a proposal, not a delivery."

Every edit the owner makes is to be folded back into the voice profile, the saved record of how the owner writes. That profile is shared by every skill that writes in the owner's name. The skill's reasoning is that a correction made once should not have to be made again, so the landscaper's preferred sign-off goes into the profile as well as into this draft.